A first-year analyst is asked to estimate what a manufacturer is worth in several ways: against similar listed companies, from its future cash flows, and as a debt-funded purchase. He also has a blank linked-statements template to fill.

The financial-analysis plugin in Anthropic's Claude for Financial Services repository has a modeling skill and a slash command for each job:

- comps-analysis (`/comps`): comparable company analysis with trading multiples
- dcf-model (`/dcf`): discounted cash flow (DCF) valuation with weighted average cost of capital (WACC) and sensitivity analysis
- lbo-model (`/lbo`): a leveraged buyout model
- 3-statement-model (`/3-statement-model`): populates 3-statement financial model templates

He types the command for the model that he needs. The repository warns that nothing in it is investment advice and that the user is responsible for verifying outputs, so the models are drafts for a qualified professional to review.